**I'm writing error handling for federation rule updates on the Claude API. Is there an endpoint-specific error code I should catch?**

Yes, handle `sandbox_egress_restricted`. The beta Update Federation Rule endpoint (`POST /v1/organizations/federation_rules/{federation_rule_id}`) can return this code with HTTP status 403. The code is the value of `error.details.error_code` in the response body, so read that field when a 403 arrives and compare it with `sandbox_egress_restricted`. Like any Claude API method, the endpoint can also return the general HTTP errors. Your handler should also expect 400 for cases such as an archived rule or an invalid reference, and 409 for a duplicate rule name.